An on-call engineer restarted the sandbox gateway overnight. On Monday a colleague tries to trim unused agent permissions based on last week's activity, and the tool declines.

In the openshell-policy reference (anthropics/claude-quickstarts), `shrink` revokes grants that show no use, so it needs complete evidence. The collector, `agentpolicy collect-audit`, outlives an OpenShell gateway that stops answering: it tries again, and its cursors show what the outage cost. It records an `audit_gap` when the gateway reports skipped lines, or when a stream cannot resume from the saved cursor because the gateway's buffer moved on or the gateway restarted. `shrink` refuses any window that contains such a gap.

After a lost cursor, the collector replays whatever the gateway still buffers. This can count an event twice, which only overstates use.